**Two hosts serve our Claude Enterprise MCP tunnel. After a test call, host A logged the request and host B logged nothing. What now?**

Keep testing. When a tunnel runs on several hosts or clusters, you read the log of `mcp-proxy` (the tunnel stack's proxy) on each one, and you repeat the tool call until each shows a new `request completed` line. Ask the member to have Claude use the connector's tool again in claude.ai, then run this on host B within 2 minutes, for a Docker Compose install:

```bash
docker compose logs --since 2m mcp-proxy | grep "request completed"
```

Repeat until host B has its own new line. The one exception is a procedure that names the install to test.